**Q: Can I shrink voyage-law-2 vectors to 256 dimensions and feed it 30,000-token filings, the way voyage-4 allows?**

Neither works. Voyage AI's `voyage-law-2` produces only 1024-dimensional embeddings, and its context length is 16,000 tokens, half of the 32,000 that `voyage-4` has. It is optimized for legal retrieval and RAG (retrieval-augmented generation).

Its finance counterpart, `voyage-finance-2`, is optimized for finance retrieval and RAG. That model does have a 32,000-token context, but it is also limited to 1024 dimensions.

Both of these domain-specific embedding models are listed under Voyage AI's previous generation. The MongoDB documentation page "Model deprecations, lifecycle states, and support" gives each model's lifecycle status and recommended replacement.